**Minimum Claude Code CLI version for the Claude for Government gateway**

The Claude Code command-line tool had its minimum accepted version set to 2.1.308 in Claude for Government release 2026.11.12.1, a breaking change to what the gateway accepts. Members on an older version can't send messages until they update. One exception applies: sessions signed in through Claude Desktop are not blocked by this minimum.